The maintainer of an internal payroll service is tired of copying Claude's suggested fixes into files by hand, running the test suite, and pasting failures back into a chat. He wants the agent to carry that cycle itself.

Claude Platform's coding agent pattern pairs two Anthropic-provided tools. The text editor tool reads and modifies files, and the bash tool runs tests and build commands. Together they give Claude the canonical software-development loop: inspect the code, make an edit, run the tests, repeat. The `tools` array in the Claude API request is:

```json
{
  "tools": [
    { "type": "text_editor_20250728", "name": "str_replace_based_edit_tool" },
    { "type": "bash_20250124", "name": "bash" }
  ]
}
```

The text editor's `name` is `str_replace_based_edit_tool`, which differs from the wording of its `type`. Both tools are client-executed, so his application performs the edits and runs the commands.